# Handover memo for a new Claude Platform administrator: Message Batches

You now look after the Workspaces where our engineers run the Message Batches API, the asynchronous way to send many Messages requests at once. Four things will come up.

**Who can reach a batch.** A batch and its results belong to the Workspace that created them. Access is limited to API requests made in that same Workspace and to users who have permission to view Workspace batches in the Console. If an engineer's script runs in a different Workspace, it cannot read the batch. Within a batch, each request is processed independently, and no data leaks from one request to another.

**The download control.** Downloading batch results in the Console can be switched off. The setting exists at two scopes: the entire organization, or one workspace at a time.

**How long results last.** Results stay available for 29 days, and they follow Anthropic's data retention policy. The count begins at the batch's `created_at` timestamp. Engineers sometimes count from `ended_at`, the time processing finished, and believe that they have longer than they do. Once the 29 days are over, the results can no longer be downloaded.

**Rate limits.** People who run interactive features will ask whether a large batch job slows them down by using up their limits. Batch usage has no effect on Messages API rate limits. The Batches API is governed by limits of its own: one kind on HTTP requests, and another on the number of requests in need of processing.